**Regex flavor for hookify patterns? And do backslashes need doubling in the YAML?**

Patterns in hookify plugin rules use Python regex syntax. They are written as raw strings, and the `/hookify` command file says there is no need to escape them in YAML. A backslash is therefore typed once, exactly as the regular expression needs it. In this rule frontmatter, `\s+` appears with a single backslash and matches the whitespace between `rm` and `-rf`:

```markdown
---
name: warn-dangerous-rm
enabled: true
event: bash
pattern: rm\s+-rf
---
```

The same holds for a path pattern such as `\.env$`, which is written in the `pattern` field with one backslash before the dot.